# Worked example: installing Claude Code 2.1.89 on two Windows machines

Two teammates want the same Claude Code release, 2.1.89, so that they can compare behavior. Priya works in PowerShell and Tom works in CMD. The prompt tells the shells apart: PowerShell shows `PS C:\` and CMD shows `C:\` without the `PS`.

Both use the native installer, which accepts a version number or a release channel name (`latest` or `stable`). Leaving the argument off would install the latest version, so each of them has to pass `2.1.89`.

**Priya, in PowerShell.** To give the installer an argument, she turns the downloaded script into a scriptblock, invokes it, and puts the version at the end:

```powershell
& ([scriptblock]::Create((irm https://claude.ai/install.ps1))) 2.1.89
```

**Tom, in CMD.** His command downloads `install.cmd`, runs it, and deletes it. The version goes directly after the `install.cmd` that runs:

```batch
curl -fsSL https://claude.ai/install.cmd -o install.cmd && install.cmd 2.1.89 && del install.cmd
```

Each then opens a new terminal window and runs `claude --version`. Both see `2.1.89 (Claude Code)`, the exact number they supplied.

Had they wanted the stable channel instead of a fixed release, the word `stable` would sit in the same position in each command:

```powershell
& ([scriptblock]::Create((irm https://claude.ai/install.ps1))) stable
```

```batch
curl -fsSL https://claude.ai/install.cmd -o install.cmd && install.cmd stable && del install.cmd
```

A channel picked this way also becomes the installation's default for auto-updates, so those machines would go on following `stable`.